`builtinBrowserBlockedDomains` is a string-array key in Claude Desktop on 3P (third-party deployments), available since 2.2553.0. It lists sites that Claude may not open, read, or act on in the app's built-in browser, and it wins even when an allowed site covers the same address. Users remain able to view the blocked sites. The refusal happens ahead of the site safety check, in which the app compares public addresses with Anthropic's site safety list, so a blocked site's address is never sent to Anthropic.

```json
{ "builtinBrowserBlockedDomains": ["example.com"] }
```